The Advisor field in the header of the Rebalance Rationale Memo, a template in Anthropic's Claude for Financial Advisors plugin, carries its own instruction for Claude:

```
**Advisor:** [name, only as the advisor gave it — otherwise leave this bracket for them]
```

The template therefore allows a name only in the form the advisor supplied it. If no name was given, the bracket stays in place for the advisor to complete.